**I want live events from a Claude Managed Agents session in Go. I guessed the method would be `Stream`, and the compiler disagrees. Does Go support streaming at all?**

Go does support it, under the name `StreamEvents`. For a session's events in Claude Managed Agents (beta), call `client.Beta.Sessions.Events.StreamEvents`. For the events of one session thread, call `client.Beta.Sessions.Threads.Events.StreamEvents`. Your guess mirrors Python and TypeScript, where the method is `stream`, as in `client.beta.sessions.events.stream`. The other Go methods for session events do match their Python and TypeScript names once capitalized: `list` becomes `List` and `send` becomes `Send`. The stream method is the one that changes, from `stream` to `StreamEvents`.